**Three demand-letter skeletons compared**

Anthropic's claude-for-legal repository includes a /demand-draft skill in its litigation-legal plugin. The skill carries five soft templates, meaning outlines of headings and expected content: payment demand, breach/cure notice, cease and desist, employment separation demand and preservation demand. They apply only when no seed doc (a provided pattern document for that demand type) exists, and Claude is told to depart from them when the facts require. This table sets three of them side by side.

| | Cease and desist | Employment separation | Preservation demand |
|---|---|---|---|
| Opening | Parties and the right asserted: trademark, copyright, contract or common law | Ex-employee relationship, dates of employment | Parties and the anticipated dispute |
| Core content | Specific infringing acts, dates, evidence | Post-employment obligations breached (confidentiality, non-solicit, non-compete, IP assignment), citing the agreement; conduct alleged | Scope by category of documents, data, systems, communications; named custodians; date range |
| What is demanded | Cease immediately, remove, account for past use, confirm compliance in writing, by a compliance deadline | Cease, return property/IP, confirm compliance | Suspend auto-delete, preserve metadata, preserve devices |
| Consequences | Litigation, injunctive relief, statutory damages if applicable, fees | Litigation, injunctive relief, fee-shifting if in the agreement | Adverse inference, sanctions, fee-shifting for spoliation |
| Before signature | Preservation demand covering documents, metadata, systems | Offer of informal resolution if strategically appropriate; preservation demand | Acknowledgment request |

All three end with a signature block. The first two treat preservation as one item near the end of a letter about something else, while the third makes preservation the whole subject. The employment separation skeleton is the only one of the three that lists an offer of informal resolution, and that item is conditional.